**Handing a task to a running agent from Python**

Dario, a backend developer, has created an agent and started a session for it, but nothing is happening because he has not yet given it any work.

In Claude Managed Agents, input reaches a session as events. With the Anthropic Python SDK, Dario calls `client.beta.sessions.events.send` with the session ID and a list of events. A person's message has the type `user.message`, and its `content` is a list of blocks, here a single `text` block. The API is in beta, so the call passes `betas` with `managed-agents-2026-04-01`.

```python
import anthropic

client = anthropic.Anthropic()
BETAS = ["managed-agents-2026-04-01"]

client.beta.sessions.events.send(
    session.id,
    events=[
        {
            "type": "user.message",
            "content": [{"type": "text", "text": "What skills are available to you in this repo?"}],
        }
    ],
    betas=BETAS,
)
```

Here `session` is the object that `client.beta.sessions.create` returned earlier.